**The knowledge-wiki quickstart: what it builds and how its directory is laid out**

Anthropic's claude-quickstarts repository on GitHub includes a Claude Managed Agents quickstart in the directory `managed-agents/knowledge-wiki`. It takes a real M&A (mergers and acquisitions) data room, the set of documents used in its due-diligence worked example, and builds it into a knowledge wiki. The wiki is plain markdown held in a versioned memory store. One dynamic workflow run performs the build, and the quickstart then queries the finished wiki.

A single file in the directory is the runnable artifact: the notebook `distill_documents_into_knowledge_wiki.ipynb`. Two other items supply material for it.

The first is the `prompts/` directory. It contains three kinds of prompt: the prompts for the consolidation agents, the prompt for the lead agent, and the prompt for the baseline analyst. The second is `utilities.py`, which holds the notebook's functions.

Apart from `prompts/` and `utilities.py`, everything else in `managed-agents/knowledge-wiki` exists to set the notebook up. A reader exploring the quickstart can therefore sort its contents into three groups: the notebook that gets run, the prompts and functions that go with it, and the setup material. Someone who wants to read how the lead agent or the consolidation agents are instructed opens `prompts/`, someone who wants to read the notebook's functions opens `utilities.py`, and someone who wants to build the data room into the wiki and query it runs `distill_documents_into_knowledge_wiki.ipynb`.